**Q: How would you lay out the Terraform for a team whose Claude workspace doesn't exist yet?**

Use two configurations with Anthropic's Terraform provider.

1. The first creates the workspace and a federation rule for it. A federation rule lets a workload exchange its identity token for a short-lived access token.
2. The second runs with a credential for the new workspace and manages the Managed Agents resources.

In the second configuration's provider block, set `workspace_id`:

```hcl
provider "anthropic" {
  organization_id = var.organization_id
  workspace_id    = var.workspace_id
}
```

With that argument set, the provider stops if the credential acts in another workspace. One exception applies on the Claude API: for a personal or service account key scoped to the organization, `workspace_id` determines the workspace instead of the credential.